Neither `allow_package_managers` nor `allow_mcp_servers` contributes a host to the web tools in Claude Managed Agents. In an environment with `limited` networking, `web_search` and `web_fetch` are matched against `allowed_hosts` only. Consider this block, where both flags are on and no host is listed:

```json
{
  "networking": {
    "type": "limited",
    "allow_package_managers": true,
    "allow_mcp_servers": true
  }
}
```

Registries and configured MCP endpoints are permitted here, but no `web_fetch` call returns a page and no `web_search` call returns a search result.